The HIPAA configuration for a Claude organization comes with an important limit: the organization's BAA does not cover connectors, plugins, or skills. That stays true after an owner turns these features on. Protected health information (PHI) must therefore be kept out of all three. The limit matters as Claude brings plugins, skills, and connectors onto one Plugins page and admins decide whether to enable Skills to keep plugins working in Claude Desktop.